**Exact about the header, tolerant about unknown claims**

Verification code for JWTs from Claude Managed Agents treats two parts of the token differently. A claim that the code doesn't recognize is ignored. The header is checked: the type has to be right, and the algorithm has to equal that of the identified key, with `none` and HMAC algorithms never accepted. A sample header is:

```json
{"alg": "ES256", "typ": "oauth-wag+jwt", "kid": "key-..."}
```

The `typ` value marks the JWT as a workload authorization grant, a beta feature available by request.